Receiving a published page and an identical HTML download forces a business owner to guess which copy counts, and the answer is always the page. Skills in Anthropic's small-business plugin therefore publish the artifact and stop, treating any .html file as scaffolding. An XLSX workbook, a DOCX redline or a PDF packet may accompany the page if the skill already promises it, since those are truly different formats. The plugin's style guide calls this "one page, one deliverable."